Judging the relative value of a bond, or of several bonds together, can combine four views: the bond's pricing analytics, its position against a yield curve, a breakdown of its credit spread, and its response to rate shocks. In the anthropics/financial-services repository on GitHub, the workflow that joins those four views belongs to the partner-built LSEG Financial Analytics Plugin. Users run it as the `/analyze-bond-rv` command.